**Q: Can I pass flags or pipe output in the status line command, like `status-line --short | head -1`?**

No. In Claude Desktop on third-party (3P), the `command` field of the `sessionStatusLine` key takes only the full path of the program that prints the status line, with no arguments and no shell syntax. A macOS or Linux value looks like this:

```json
{ "sessionStatusLine": { "command": "/opt/example/bin/status-line" } }
```

For a Windows path, double each backslash, because the value is JSON:

```json
{ "sessionStatusLine": { "command": "C:\\Program Files\\Example\\status-line.ps1" } }
```

Any options or piping that you need belong inside the program itself.